**Q: I'm moving from the simple streaming loop to the reference custom tool loop in Claude Managed Agents (Python). Can I keep my tool runner and my approval prompt as plain functions?**

They need to become `async`. You write both functions yourself: `call_tool(name, input)` runs a custom tool, and `approved_by_user(name, input)` gets the person's decision. The simple streaming loop calls them directly, but the reference loop uses `asyncio` with `AsyncAnthropic` and awaits each of them:

```python
approved = await approved_by_user(call.name, call.input)
text = await call_tool(call.name, call.input)
```

Declare them to match:

```python
async def call_tool(name, input):
    ...

async def approved_by_user(name, input):
    ...
```

The loop uses the first function's return value as the result text, and turns the second's into `allow` or `deny`.